Clones keep failing at a newspaper's digital desk, where agents are meant to work on the article layout engine. The operations engineer is puzzled, because the firewall permits outbound traffic only through the company proxy and she has already set `HTTPS_PROXY` on the agent server. The Git host is also listed in `git.allowed_hostnames`.

The proxy variable doesn't apply to this traffic. A self-hosted Claude Managed Agents server connects to the Git host directly, and Git traffic doesn't use `HTTPS_PROXY`. A network that blocks everything except the proxy therefore blocks the path that the server needs. The fix is in the network rules, which must allow the direct connection from the self-hosted server to the Git host.